# On-call runbook: Claude Agent SDK containers

Each agent session in this service is a Claude Code CLI subprocess that the Claude Agent SDK starts. Match the symptom and work through the checks.

**Symptom: the service starts and cannot locate the CLI.**
For a Python service, compare the application's `PATH` with the one in your shell, since containers and service managers can run the app with a different value. For a TypeScript service, confirm that the image build installed the SDK's optional dependencies and that `pathToClaudeCodeExecutable`, if set, refers to a file present in the image.

**Symptom: the CLI file exists and still does not start.**
Confirm that the binary matches the container's architecture and libc. Confirm that it kept its execute permission through the image build.

**Symptom: the Claude Code process exited partway through a run.**
Record the SDK language and whether the CLI reported an error result first. Those two things determine which error the application receives.

**Symptom: memory use climbs on hosts with long sessions.**
This is a known limitation. Cap how long sessions last, or recycle the subprocesses periodically.

**Symptom: a subagent runs far longer than expected.**
The SDK gives subagents no wall-clock deadline. `CLAUDE_ASYNC_AGENT_STALL_TIMEOUT_MS` is not one either: its watchdog fires when a subagent stops producing output, and it does not limit total runtime. Check that the subagent's `AgentDefinition` sets `maxTurns`, and add it if it is missing.